**Is Managed Agents generally available yet? And where can I call it from?**

Not yet. Claude Managed Agents is still in beta, and it has that status on both platforms that offer it: the Claude API and Claude Platform on AWS. Its beta header is `managed-agents-2026-04-01`. A beta header is the identifier that marks a request as using a beta feature, so copy this one exactly, date included. Running on Claude Platform on AWS doesn't change the maturity level, because Managed Agents is listed as beta there just as it is on the Claude API.